**If a geometry estimate has reached the quoting step in claude-for-manufacturing, can the skill that receives it just take it as approved?**

It cannot. Rule 8 of the handoff contracts in Anthropic's claude-for-manufacturing plugin, the files that define the shape one skill emits and another consumes, has a consumer read the approval state rather than infer approval from context. For the geometry estimate, that state sits in the `approval` fields, where `approval.status` is `draft`, `confirmed` or `declined`. The consumer of this contract is the `quote-build` skill, at its hours step. The skill that built the model always emits `draft` and only the estimator changes it at Gate 3, so an estimate's arrival at the next step does not show that anyone confirmed it.